Imagine a web agent prototyped on the Claude API that may later be deployed on Amazon Bedrock, Claude Platform on AWS or Microsoft Foundry (hosted on Azure), with the destination still undecided. The team wants an Opus model that remains supported wherever it lands. For the browser and computer use toolsets in the Python and TypeScript SDKs, which are a Messages API beta, three versions appear on every supporting platform: Claude Opus 4.8, Claude Opus 5 and Claude Opus 5.5.